A freelance developer builds admin scripts for several clients. One of them uses Claude through the Claude Console and asks for a script that rolls shared Plugins back to older builds, like the one she wrote for another client.

Whether she can deliver depends on the kind of organization. The Claude Plugins API, including the Update Plugin endpoint (`POST /v1/organizations/plugins/{plugin_id}`) that changes which stored version members are served, is available to Claude Enterprise organizations only. It is not available to Claude Platform (Claude Console) organizations, so the script cannot work for this client's organization. Organizations with HIPAA readiness enabled are excluded as well.

Before quoting such work, she asks two questions: is this a Claude Enterprise organization, and is HIPAA readiness enabled? The Plugins API is usable only when the first answer is yes and the second is no.